**I followed the ordering advice to the letter, yet cache usage is still lopsided across my Claude effort runs. Is the whole sweep junk?**

You can still use it, with two adjustments. Running each `output_config.effort` level to completion in a stable order is meant to make prompt cache reads comparable in a Claude API effort sweep, but the cache meters can still end up materially different between settings.

When they do, first state the discrepancy in your report, so that readers know the runs weren't equal on caching. Second, weight your reading toward output-side cost. The cache gap affects what each run paid for input, so output-side cost is the better basis for judging the difference between levels.